The alerting at a dog-walking marketplace fires on error events, and it stayed quiet all morning. Yet the route-planning agent, newly moved to a Mac in the office and given saved notes about each dog, never did anything. Its session just shows as idle.

That silence is the expected symptom when a macOS host for Claude Managed Agents (beta) lacks the `/mnt/memory` setup. The saved notes are a memory store, and the self-hosted worker has to create a directory for the store under `/mnt/memory`. It can't, so it fails the work item. The session remains idle, and no error event is emitted.

Check the Mac directly:

```bash
ls -ld /mnt /mnt/memory
```

On a prepared Mac, the first line ends with `/mnt -> System/Volumes/Data/mnt`, a link defined through `/etc/synthetic.conf`, and the second shows the worker's user as owner.